**I've bought Reddit ads for years and I'm looking at Reddit Ads by Markifact for Claude. My understanding is that it goes beyond ad creation and handles targeting, spend and reporting too. Have I got that right?**

That matches what Markifact says about it. The plugin's listing in the Claude marketplace describes Markifact's Reddit Ads MCP as able to target in three ways: by communities, by interests and by keywords. Budgets and audiences are both named as things it manages, and it pulls reports as well. Keep in mind that the listing also states that every change waits for your approval, so an adjustment to a budget, an audience or a keyword target is held until you accept it.